**Q: Our Anthropic account team says they already gave our organization Enterprise Frontier Safeguards. Do we still click through the terms, and who has to do it?**

No, you can skip accepting. On Claude Platform, accepting the terms is how an organization gets access to Enterprise Frontier Safeguards (EFS, currently in beta), so the step is unnecessary once your account team has granted access. An organization without that grant needs an Organization Admin to accept on its behalf, and accepting also enables an Organization Admin to turn off Anthropic Human Review.

Either way, whoever sets up EFS must hold the Organization Admin role in the Claude Console. Access alone doesn't turn EFS on for any workspace; an Organization Admin does that afterward, workspace by workspace.